Priya has just joined a small firm that looks after the computers of several local businesses. On her first morning, a colleague mentions that the team works through a tool she has never heard of, and she wants to know what kind of product it is and whether it was built for companies like hers.

The tool is LogMeIn Resolve. It is a platform for unified endpoint management, abbreviated UEM, and for remote monitoring and management, abbreviated RMM. It is aimed at two groups: internal IT teams that support their own organization, and managed service providers, or MSPs. Priya's firm, which handles IT for outside clients, falls into the second group. A LogMeIn Resolve connector for Claude is also listed in the Claude marketplace on claude.com, and more about the product is at logmein.com/products/resolve.